**Letting a second organization's accounts into Claude Desktop**

Suppose Claude Desktop blocks accounts outside your organization and one other organization needs access. Go to **Organization settings > Desktop 3P > Connection** in the Enterprise Admin Console and find **Desktop sign-in**. Choose **Edit list**, put the other organization's ID on a separate line beneath yours, then choose **Save**. Order matters when blocking isn't on yet: save first, and turn on the block afterward. The row being edited is **Allowed organizations**, and devices with `forceLoginOrgUUID` deployed through device management follow that key's value instead.